`MAX_CONCURRENT` and `MAX_TOTAL_SUBTASKS` are two separate caps in Anthropic's Python example of an orchestration mode, a Claude API session switch for fan-out to parallel subagents. The first limits simultaneous subagents to 10. The second limits the subtasks queued in one call to the Workflow orchestration tool to 200 when the `DOC_TEST_MODE` test switch is unset. Keeping them apart lets the model plan a large backlog without launching everything at once. The PHP port runs sequentially and ignores `MAX_CONCURRENT`.

```python
MAX_CONCURRENT = 10
MAX_TOTAL_SUBTASKS = 2 if DOC_TEST_MODE else 200
```